**Spotting a failed compaction in a beta Claude reply (C#)**

Failure of compaction shows up as a null inside the response. To detect it with the Anthropic C# SDK, walk through the content blocks of the `BetaMessage`, narrow to the compaction variant, and compare its `Content` with null. Do not write that content anywhere, whether to the console or to a log, because it can hold secrets. The narrowing call is `TryPickCompaction`, and the type that it yields is `BetaCompactionBlock`.

```csharp
foreach (BetaContentBlock block in resp.Content)
{
    if (block.TryPickCompaction(out BetaCompactionBlock? compaction)
        && compaction.Content is null)
    {
        Console.WriteLine("compaction failed");
    }
}
```